When a contact, demo or quote form on a WordPress site needs better completion and better lead quality, the work includes deciding on required and optional fields, handling consent, and placing the form through shortcodes, Elementor or Gutenberg. Drafting those pieces is the job of `wordpress-contact-quote-form-optimizer`, one of six skills in the Claude marketplace plugin WordPress Lead Generation & CRO - Automations.app.